**Why Claude Code asks to keep or delete a skill, plugin or marketplace**

A prompt asking whether to keep or delete a skill, plugin or marketplace means Claude Code found that the item's source is no longer available. This came from a background check introduced in version 2.1.359 (January 5, 2027), limited to interactive sessions that have auto-update on. Two behaviors are worth knowing: the host of every source is contacted, and your git login may be used for private repositories. The switch that disables the check is `CLAUDE_CODE_DISABLE_NONESSENTIAL_TRAFFIC`.